**Q: I heard there's a way to run my social accounts without leaving Claude Code. What is it called, and who's behind it?**

One option is Postiz, a social media automation plugin for Claude Code. Nevo David made it, and it is listed in the claude.com plugin marketplace. The plugin covers four main jobs: scheduling posts, managing integrations (your connected social media accounts), uploading media and tracking analytics. It does this across 28+ platforms, and you do all of it from within Claude Code. The listing summarizes Postiz as a "Social media automation CLI", where CLI stands for command-line interface.